A pitch book needs a single page on merger consequences, and the numbers behind that page sit in a spreadsheet. The spreadsheet is an Excel workbook holding assumptions, sources and uses, the pro forma income statement, the accretion/dilution summary, the sensitivity tables and the breakeven analysis. That workbook and the one-page summary are the specified output of the merger-model skill in the investment-banking plugin of Anthropic's anthropics/financial-services repository.